A scheduled time of day or an external system can act as the trigger that starts an agent session at Ramp, and the session sometimes notifies people by direct message or in channels. According to Rahul Sengottuvelu, Ramp's Chief Technology Officer, automations of this kind had overtaken humans as the origin of sessions by the time he spoke with Boris Cherny for Anthropic's Office Hours series. The sessions he was counting belong to Inspect, the background agent Ramp runs internally.